An agency builds quiz bots for several clients from one AWS account. Connecting a bucket for the newest client, its developer sees a single failed check that begins "Another organization's External Storage" and assumes that a fresh AWS account is needed.

The account can stay. In Enterprise Frontier Safeguards (EFS, beta), an External Storage is Anthropic's record of your bucket. This **Test setup** check fails when another Anthropic organization has used part of the setup, or when a different AWS account already uses the bucket name. Storage destinations of a deleted organization can count as well.

Since another organization has used this account, the developer first confirms that the deployed file is the one that the **Connect storage** dialog gives for this Amazon S3 bucket, then tests again. If the failure persists, the next step is a new bucket name with its own key and roles.